# Decision guide: giving a sandboxed command more room in the TypeScript Agent SDK

When a command needs more access than sandbox mode grants, the `sandbox` option of `query()` (type `SandboxSettings`) offers several settings. Some adjust file access while the command stays inside the sandbox, and others move the command out.

**Does the command need to write to another location?** Add the location to `filesystem.allowWrite`, the list of file path patterns that receive write access. The `filesystem` property takes a `SandboxFilesystemConfig`, which has four optional `string[]` fields: `allowWrite`, `denyWrite`, `denyRead` and `allowRead`. Any field that you omit defaults to an empty array.

**Does it need to read something under a path you closed with `denyRead`?** Use `filesystem.allowRead`, whose patterns re-open reading inside a `denyRead` path. If your `denyRead` entries are in the `sandbox` option, the `allowRead` entries go in that same option.

**Do you know in advance which commands should bypass the sandbox?** List them in `excludedCommands`, for example `['docker *']`. These entries take a call out of the sandbox with no model involvement.

**Should the model be able to ask case by case?** That is the job of `allowUnsandboxedCommands`, which defaults to `true`. The model requests unsandboxed execution by putting `dangerouslyDisableSandbox: true` in the tool input, and Claude Code evaluates permissions for the request. Commands that run with this flag have full system access.

| Need | Setting | Stays sandboxed? |
| :- | :- | :- |
| Write access to a path | `filesystem.allowWrite` | Yes |
| Read exception inside a denied path | `filesystem.allowRead` | Yes |
| Exit chosen by the developer | `excludedCommands` | No |
| Exit requested by the model | `allowUnsandboxedCommands` | No, if permitted |